Running Anthropic's cookbook for Claude Managed Agents (its hosted runtime for stateful, tool-using agents) from start to finish takes no database setup and no API sign-up, and `ANTHROPIC_API_KEY` is the only credential to wire. This is possible because the notebooks draw on small, self-contained input files that are committed alongside them. Those files live in the `managed_agents/example_data/` directory of the claude-cookbooks repository on GitHub.